# Worked example: combining Claude Code extensions for a web service

A team maintains a service with a database, a deployment routine, API conventions, and a linter. In Claude Code, each extension solves a different problem: CLAUDE.md handles always-on context, skills handle on-demand knowledge and workflows, MCP handles external connections, subagents handle isolation, and hooks handle automation. The team assigns each need accordingly.

**Conventions (CLAUDE.md + Skills).** CLAUDE.md carries the short always-on rule "follow our API conventions." The full API style guide lives in a skill, which loads on demand. The deployment workflow becomes a skill as well.

**Database (Skill + MCP).** An MCP server provides the connection to the database. A skill documents the schema and query patterns, which teaches Claude to use that connection well.

**Linting (hook plus skill).** A hook on the `PostToolUse` lifecycle event runs the linter after edits and sends the errors to Claude. A `/fix-lint` skill supplies the team's own rules for fixing those errors.

**Audits (Skill + Subagent).** A skill can spawn subagents for parallel work. The team's `/audit` skill kicks off security, performance, and style subagents, each working in isolated context.

**Alerts (Hook + MCP).** A hook can trigger external actions through MCP. Here a post-edit hook sends a Slack notification when Claude modifies critical files.

The finished setup uses MCP in two roles. In the database pattern, Claude uses the connection with guidance from a skill. In the alert pattern, a hook triggers the external action when its event occurs.